**"Client-side checks" and "server-side checks"**

"Client-side checks" and "server-side checks" are the terms used in announcements about the end of Claude Code's built-in Auto mode safety check on February 16, 2027. "Client-side checks" means the built-in safety check in Claude Code, which runs Claude Desktop's sessions. "Server-side checks" means the review of Claude's actions that the model provider performs, for example in a Claude Desktop deployment on Amazon Bedrock Mantle.